**Q: Moda plugin for Claude: static social graphics only, right? No animation?**

That belief is mistaken. Moda's Claude marketplace listing names three kinds of moving content that the plugin can create: animated posts, motion graphics, and video overlays. Motion graphics even appear in the plugin's tagline, "Fully editable PowerPoints, Meta ads, motion graphics & social." The listing has a separate line for advertising and social work, which covers Meta ads, social posts, carousels, images, and banners. A marketer could therefore ask Claude for a banner or a carousel through Moda, and could also ask for an animated post or an overlay for a video.